Clients of a Zoom Video SDK app fetch a short-lived token by calling a URL, and the developer takes that URL from the backend deployment config. The Zoom plugin's Video SDK reference, published in the anthropics/knowledge-work-plugins repository, treats this setting as required and stores it in the environment variable `VIDEO_SDK_TOKEN_ENDPOINT`.